Deciding what belongs in a company-wide newsletter comes down to five priorities. Claude should favor items with impact across the company over team-specific details, and should concentrate on leadership announcements, major milestones and achievements, news affecting most employees, and recognition or press from outside. These priorities are listed in company-newsletter.md, the newsletter guide of the internal-comms skill in Anthropic's anthropics/skills repository on GitHub.